`aic_archive:read:admin`, `dialer:read:admin` and `dialer:write:admin` are three Zoom classic OAuth scopes (app permissions) that appear without any associated APIs in the classic scopes reference of the partner-built Zoom plugin, kept in `anthropics/knowledge-work-plugins`. The first sits under Zoom AIC and views all users' AIC archive files. The other two sit under Zoom Auto Dialer: `dialer:read:admin` is described as "View Dialer" and `dialer:write:admin` as "Manage Dialer".